Photographers on a portfolio-hosting site can paste in their own Claude API key to generate gallery blurbs. The TypeScript backend keeps one shared client and overrides the key per call with `headers: { "X-Api-Key": otherKey }` in the request's options. Once `@anthropic-ai/sdk` is at v1, which uses API version `2026-10-21`, a test stub shows the site's key travelling alongside the photographer's.

The cause is that v1 sends the client's `apiKey` as `Authorization: Bearer <key>`. An `X-Api-Key` header on the request no longer replaces it, so both keys go out.

To use a different key for a single request, set `Authorization` in that request's `headers` to `Bearer ` followed by the other key:

```typescript
// Before
headers: { "X-Api-Key": otherKey }

// After
headers: { Authorization: `Bearer ${otherKey}` }
```